**Q: Okay, my Claude Agent SDK script is written. What do I type to run it?**

That depends on the language and on how you installed the SDK. For TypeScript, use tsx, which runs TypeScript files directly:

```bash
npx tsx agent.ts
```

An existing project that uses CommonJS needs the script to be named `agent.mts`, so that tsx treats it as an ES module and top-level `await` works:

```bash
npx tsx agent.mts
```

For Python installed with uv:

```bash
uv run agent.py
```

For Python installed with pip, keep the virtual environment activated and run:

```bash
python agent.py
```